**Four mistaken beliefs about a personal Microsoft account connected to Claude**

These corrections apply to Claude's Microsoft 365 connector with a personal account, such as Outlook.com, on Free, Pro, Max and Ultra plans.

**"The connection is read-only until I enable something."** Write tools, the tools through which Claude modifies data, are included and stay on unless you turn them off under Tool permissions. When you ask, Claude can draft, send and organize email, which includes managing categories and moving messages to Deleted Items. It can create, update and delete calendar events and send invitations to attendees. In OneDrive it can create, update, rename, move and delete files, with deleted files going to the recycle bin.

**"If Claude can read a file, it can email it."** Attachments aren't currently supported in write tools. Claude can't send, forward or draft an email with an attachment. Per-user limits apply to write tools as well.

**"Everything that Claude touches is marked."** Emails that Claude sends, forwards or drafts carry a header that identifies them as agent-initiated. Calendar invitations have no such tag, and drafts that Claude didn't create have none either.

**"Clicking Disconnect erases the grant."** Finding Microsoft 365 in your connected services and clicking "Disconnect" removes Claude's access, so Claude stops reading or changing anything in that Microsoft account. The permission that you granted is a separate matter. It remains active in your Microsoft account, and you have to remove it there.